**Debugging something odd: my Claude Managed Agents session overrides `model` with the string `claude-opus-5-6`, and the `effort` I set on the agent seems gone. Bug?**

That is the intended behavior in the Managed Agents beta. When an `agent_with_overrides` session supplies its own `model`, the agent's `effort` setting isn't carried over. Your override names no `effort`, so the session runs at the default effort level of the overriding model, `claude-opus-5-6`. To control it, use the object form of `model` and state the level there, where it is applied:

```json
{
  "agent": {
    "type": "agent_with_overrides",
    "id": "agent_abc123",
    "model": { "id": "claude-opus-5-6", "effort": "<your effort level>" }
  },
  "environment_id": "env_abc123"
}
```